Giving students practice exams with individual feedback takes several steps: someone has to write curriculum-aligned questions, read handwritten answers, score them against a structured rubric and tell each student how to improve. Pratham, the education nonprofit founded in India, built one end-to-end system that uses Claude on the Claude Platform for all of these steps. Pratham calls it the Anytime Testing Machine (ATM).